`ToolResultBlockParam`, `ContentBlockParam` and `CodeExecutionTool20260120` are the key types for programmatic tool calling in the Anthropic C# SDK for the Claude API. The feature is non-beta, which places its requests on `client.Messages.*`. The suffix on the code execution class matters: the type listed for Agent Skills is a differently named one, `CodeExecutionTool20260521`, while programmatic tool calling is paired with the 20260120 version.